**With the Zoom plugin's virtual-agent skill, I assumed `ZVA_ENV` was the usual switch for `dev`, `staging` or `prod`. Is that right?**

No. Despite its name, `ZVA_ENV` sets the deployment region for Zoom Virtual Agent, and the two values listed for it are `us01` and `eu01`. That definition comes from the environment-variables reference in the virtual-agent skill of the partner-built Zoom plugin, found in Anthropic's knowledge-work-plugins repository, where `ZVA_ENV` is one of the Web Embed Runtime variables.

To select the `eu01` region in a shell, you would write:

```bash
export ZVA_ENV="eu01"
```

For the other region, put `us01` in its place.